**Why the `anthropic` Python package has both MIT and Apache terms**

Two licenses can apply to this library's code, depending on timing. Releases that came out before the project moved away from the MIT License are still MIT-licensed, as are third-party contributions merged ahead of that move, and `LICENSE-MIT` covers them. Apart from those exceptions, the Apache License, Version 2.0, found in `LICENSE`, governs the project, which is the Anthropic SDK for Python in the anthropics/anthropic-sdk-python repository.